**Q: Am I right that some part of the AI CRM by MakeBox plugin figures out which account I'm on and sticks to what I'm allowed to do?**

Yes, that part is ai-crm-overview. According to the plugin's Claude marketplace listing, this component is for working with the authorized AI CRM by MakeBox location, and it has three stated jobs: identifying the current account, finding CRM (customer relationship management) tools, and following the user's permissions. Your description matches the first and third of those. The second, finding CRM tools, is the one you left out. The plugin as a whole works with an authorized CRM location through MakeBox MCP.